**Gusto `record_time`: required fields and corrections**

`record_time` writes time entries in Gusto. The connector notes in Anthropic's small-business plugin list its required parameters: `company_uuid`; `company_member_uuid`, taken from `list_time_records` and not an employee uuid; `shift_started_at` and `shift_ended_at`, as ISO8601 times in the past with an explicit UTC offset; and `timezone`, as an IANA name. `on_existing` defaults to `add`, so a correction must pass `shift_id` along with the following, or the hours land twice:

```
on_existing: update
```

On native tracking `shift_id` is the id under `shifts`. On third-party tracking it is the timesheet's top-level id; the nested entry id is refused.